**Intermittent empty summary: is my parser broken?**

*Every so often my history-replacement code crashes on Claude Opus 5.6 because the compaction block has nothing inside. Chats without tools never do this. SDK bug?*

This is a known limitation of threshold compaction (beta, Messages API). When a request includes `tools`, the model, Claude Opus 5.6 in your case, occasionally calls a tool during the internal summarization step instead of writing the summary. The response then holds a `compaction` block with `content: null`.

To prevent it, set compaction's `instructions` to a prompt that explicitly tells the model not to call tools. A message thread doesn't accept `instructions`, so that fix is unavailable there. In Python, also test for missing content before replacing history:

```python
compaction_block = next(
    (block for block in response.content if block.type == "compaction"), None
)
has_summary = compaction_block is not None and compaction_block.content is not None
```